# Spot the bug: four tool-change messages for the Claude Messages API

Mid-conversation tool changes, a beta that requires a beta header, offer or withdraw tools through `tool_addition` and `tool_removal` blocks in a `role: "system"` message. Assume a Claude API request whose `tools` array declares `search_orders` and `issue_refund`. Three of these cases contain a fault.

**Case 1**

```json
{"type": "tool_removal", "tool": {"type": "tool_reference", "name": "issue_refunds"}}
```

The name has a stray `s` and matches nothing in `tools`. The request fails with a 400, and on the Claude API `error.details.error_code` reads `tool_reference_unresolved`. References only work for declared names, which is the reason to declare the full tool set up front.

**Case 2**

```json
{"type": "tool_addition", "tool": {"type": "mcp_tool_reference", "name": "create_ticket"}}
```

A reference to one MCP connector tool needs `server_name` alongside `name`. For comparison, `mcp_toolset_reference` covers an entire MCP toolset with `server_name` alone, and `tool_reference` identifies a tool from `tools` with `name` alone.

**Case 3**

```json
{
  "role": "system",
  "content": [
    {"type": "text", "text": "Refunds are closed for this order."},
    {"type": "tool_removal", "tool": {"type": "tool_reference", "name": "issue_refund"}}
  ]
}
```

This one is valid. Tool blocks may stand alone in `content` or sit beside `text` blocks, and the `tool` field correctly holds a reference. Only a tool being defined in the message itself uses something other than one of the three reference types.

**Case 4**

The application appends the message from Case 3 immediately after a paused turn. The content is fine, but the position is not allowed, because a system message with tool blocks cannot directly follow a paused turn. It must also satisfy the usual placement rules for mid-conversation system messages.